Wei is rolling out a Claude Code plugin that has a couple of adjustable settings, and he wants them filled in during installation as part of one scripted command.

The `--config <key=value>` flag of `claude plugin install` sets a `userConfig` option that the plugin's manifest declares. He repeats the flag for each option. Suppose the manifest declares options named `style` and `width`:

```bash
claude plugin install formatter@my-marketplace \
  --config style=compact --config width=100
```

A second key form reaches a different place. A key written `<server>.<key>` sets a setting that a bundled MCP server declares in its own `user_config`, and it applies to a bundle file shipped inside the plugin. This dotted form requires Claude Code v2.1.285 or later.